Once an asynchronous Claude batch has ended, its requests may not all share one fate, so the reading code has to sort them. Four outcomes exist in the Message Batches API: `"succeeded"`, `"errored"`, `"canceled"` and `"expired"`, stored in `result.result.type`. A TypeScript program walks through them with `for await` over the awaited value of `client.messages.batches.results`, passing the batch's `id`.

```typescript
const done: string[] = [];
const notDone: string[] = [];

for await (const result of await client.messages.batches.results(
  messageBatch.id,
)) {
  switch (result.result.type) {
    case "succeeded":
      done.push(result.custom_id);
      break;
    case "errored":
    case "canceled":
    case "expired":
      notDone.push(result.custom_id);
      break;
  }
}
```